**Cleaning up after an abandoned idea**

Carla shelved her recipe-app side project. Last week she had relocated two chats and a cloud session into its coordinated workspace, and she wants to clear out the clutter without guessing what removes what.

That workspace is a Claude Code project (Projects is in public beta). **Move to project**, offered on Pro, Max, Ultra, and Team plans with Projects, made each chat or cloud session a thread, started from a copy, and archived the original.

If Carla deletes the project, or chooses **Delete** in a moved thread's menu, the archived chat or cloud session is usually deleted too. She should check her archive afterward, and delete the original there if it remains. Removing only the archived original does less, since the thread and its files stay in the project.